An SDK worker embedded in a webhook server, one way to self-host Claude Managed Agents (beta), gets canceled through the server's own shutdown hook. The worker must not take over the server's signals. This differs from an SDK worker that is its own process, which you cancel from a signal handler. Cancellation is what lets the worker shut down a running session before it exits; a killed process runs no teardown.